**Q: We're on Enterprise, and I haven't configured Claude Science in Claude yet. What state is the option for importing old app work in right now, and does setup change it?**

Before your first pass through **Set up**, **Allow members to add previous Claude Science app work** mirrors the choice you made in the standalone Claude Science app. If you never made a choice there, it is off. Inside **Set up** the default is on, so turn it off at that point if you don't want members adding app work.

That behavior holds for Enterprise organizations without HIPAA or FERPA compliance enabled, customer-managed encryption keys (CMEK), zero data retention for Claude Code, or an unsupported data and compliance configuration. For organizations with any of those, an admin has to turn the setting on in **Organization settings > Claude Science**.